To find out who runs an MCP Working Group or Interest Group, which organization each person belongs to, how to find them on GitHub and what term they serve, a reader checks one table in the group's charter. What those Leads or Facilitators must satisfy and do is written elsewhere, in governance rules shared by all Model Context Protocol groups. The table, with its Role, Name, Organization, GitHub handle and Term entries, makes up the Leadership section in the charter template of SEP-2149, a Final process proposal created on 2025-01-15.